A consultant maintains one search helper for several clients. Some run Glean itself and others run a Glean-compatible backend. He wants to narrow results by app, by writer and by how recently a file changed, and he needs to know which of these will work everywhere.

In a Glean `POST /rest/api/v1/search` request, each FacetFilter in `requestOptions.facetFilters` names the facet, or field to filter on, in `fieldName`. The enterprise-search skill's API reference in Anthropic's anthropics/claude-tag-plugins repository says `datasource` is universally supported. Real Glean also supports `type`, `tag`, `author`, `last_updated_at` and datasource-specific facets.

Filtering by app is therefore the portable case:

```json
{"fieldName": "datasource",
 "values": [{"value": "confluence", "relationType": "EQUALS"}]}
```

For writer and recency he uses `author` and `last_updated_at`, which are listed for real Glean, so he cannot assume them on the compatible backends.